Suppose the same computer use tool definition is sent to Claude Fable 5.2 on two platforms: Amazon Bedrock does not reject it, yet Claude Models on Google Cloud (Anthropic managed) does. Claude Mythos 5.2 shows the same split. The tool version is a known cause of this pattern. Bedrock is the only place where these two models don't reject `computer_20251124`, and all the other platforms refuse that version for them.